The key cache in the `anthropics/claude-tag-wif-gateway-sample` gateway, implemented in `gateway/jwks.py`, holds the keys used to verify Claude Tag identity tokens. When a token arrives with an unknown key id (`kid`), the cache refreshes once before the gateway rejects the token. That single refresh absorbs key rotation, and the README notes that it implements the troubleshooting advice given in the Claude Tag documentation.